An infrastructure engineer at a logistics firm inherits two small services that give Claude tools, one in TypeScript and one in Python. She asks where they can run and how to package them.

Both came from the scaffolds in the `build-mcp-server` skill of Anthropic's `mcp-server-dev` plugin, which produce remote streamable-HTTP MCP servers. The TypeScript one is built on Express and runs on any Node host; the skill lists Render, Railway, Fly.io and a VPS as examples. To containerize it, she starts from the `node:20-slim` image, copies in the code, and uses these two commands, the second of which starts the server:

```bash
npm ci
node dist/server.js
```

The Python service uses the FastMCP framework. It is deployed the same way, with a Python base image in place of the Node one.